**Haiku on AWS: can it take a task budget? And what else is covered, in case we switch?**

Yes, `claude-haiku-5-5` is supported, and Claude Platform on AWS offers the feature in beta. Task budgets (advisory token allowances for an agentic loop, header `task-budgets-2026-03-13`) work with these models:

- Opus: `claude-opus-5-6`, `claude-opus-5-5`, `claude-opus-5`, `claude-opus-4-8`, `claude-opus-4-7`
- Sonnet: `claude-sonnet-5-6`, `claude-sonnet-5-5`
- Haiku: `claude-haiku-5-5`
- Fable: `claude-fable-5-2`, `claude-fable-5-1`, `claude-fable-5`
- Mythos: `claude-mythos-5-2`, `claude-mythos-5-1`, `claude-mythos-5`, `claude-mythos-preview`

Besides Claude Platform on AWS, the beta is available on the Claude API, Microsoft Foundry and Claude Models on Google Cloud, in both its Anthropic managed and Google managed forms.